On-demand loading through the tool search tool keeps tool choice accurate in large catalogs on Claude Platform. The underlying problem has a threshold: with more than 30–50 tools available at once, Claude's ability to pick the right one degrades. Because Claude 4.5 and later models that use the search tool choose from a small, relevant set and not from the whole library, selection accuracy remains high even when the catalog holds thousands of tools.